Three skills are cross-referenced from the debugging slash workflow of the partner-built Zoom plugin for Claude in anthropics/knowledge-work-plugins. One is `setup-zoom-oauth`, which handles the choice of auth model, scopes and redirect flow for a Zoom app; the other two are `design-mcp-workflow` and `debug-zoom-integration`. All three appear under the "Related Skills" heading of `/debug-zoom`, the skill for isolating the failure point in a broken Zoom integration.